**Minutes instead of a transcript: an analogy for on-demand compaction**

A committee that has met for hours can pause and ask its secretary for minutes. The secretary does not answer the question still on the table; the minutes record that it was raised. When the meeting resumes, members work from the minutes and set the transcript aside.

On-demand compaction, a Claude API beta enabled by the header `compact-2026-09-04`, follows the same pattern.

The chair who calls the pause is the application. It decides when summarizing happens, and it does so by sending one request that includes the `compaction` parameter. This control over timing is the reason to pick the feature.

The minutes are the response. Its `content` array has exactly one entry, a block whose `type` is `"compaction"`, and its `stop_reason` is `"compaction"`. Neither a reply nor thinking accompanies the block.

The open question stays open, because the request sits outside the conversation's turns. Take a recipe-app conversation with `claude-opus-5-6` whose final message reads "Good. Now suggest field names for Recipe." The summary lists the agreed entities and closes with "The user then asked for field names for Recipe." No field names appear.

Resuming the meeting means rebuilding `messages`. If four messages (user 1, assistant 1, user 2, assistant 2) were summarized, all four leave the history. The next request starts with the compaction block, followed by user 3, and Claude reads the summary where those four messages once stood.